How much testing process-level controls need under SOX 404 can depend on how well the organization's broader controls work. When those wide-reaching controls are effective, the extent of process-level testing may be reduced. This guidance comes from `audit-support`, a skill in the finance plugin of Anthropic's `knowledge-work-plugins` repository, which refers to the broader controls as entity-level controls. The skill adds that qualified financial professionals should review all testing workpapers and assessments, since it does not give audit or legal advice.